`grep "= 0" SDK/x64/h/*.h` is the command that the Zoom plugin's `zoom-meeting-sdk-windows` skill recommends for verifying which methods the Zoom Windows Meeting SDK requires. It searches the SDK's header files under `SDK/x64/h/` for the text `= 0`. The skill suggests it for anyone working with an SDK version other than v6.7.2.26830, the release on which its documents are based, because other versions may require different callback methods.

```bash
grep "= 0" SDK/x64/h/*.h
```